**Q: How should I read "$20,000.00 used (5%) · $280,000.00 expired" on the Claude for government Billing page? Is that all-time?**

It isn't all-time. That is the "Used and expired" line, shown under the billing account's balance, and it covers the period since credit was last added to the account. In your example, $20,000.00 was used in that period and $280,000.00 expired without being spent. Add those two amounts to the remaining balance and you get the total displayed beside the balance. Both figures return to zero the next time credit is added. The billing account is the funding pool for one or more organizations in your tenant, and Anthropic is the one that adds credit to it.